**Layout of a Claude Office add-in export on macOS**

A macOS export made by `scripts/export-addin-data.sh`, from Anthropic's `claude-for-msft-365-install` plugin, is grouped first by Office app and then by website. Each Office app has its own sandbox and so keeps separate history. Inside a website folder such as `Excel/pivot.claude.ai/` are `claude-chat-history`, `claude-local-skills`, `claude-mcp-gateways`, `claude-memory` and a per-origin `local-storage` folder. A non-default port stays in the folder name, as in `addins.contoso.com_8443`, because `:8443` makes a different origin (scheme, host and port) and thus a different store.